A developer at a museum, Hana, is cataloguing a photo archive with Claude and packs a large batch of images into one call. Before running the job overnight, she wants to know what failure to expect if a batch turns out too big, so that her script can recognize it.

A request to the Messages API or the Token Counting API that goes past the size limit returns a 413 request_too_large error: the status code is 413 and the error is named `request_too_large`. On the native Claude API, which Hana uses, that limit is now 128 MB, raised by Anthropic from 32 MB. A 140 MB batch would therefore get the 413, while a 100 MB batch is within bounds. Her script can watch for `request_too_large` and, on seeing it, divide the images into smaller requests that each stay within 128 MB.